**Q: How do I get the effective settings for a Claude Tag Slack channel, meaning what's really in force and not only what's saved on the channel?**

Send the optional boolean query parameter `include_inherited=true` to the Claude API's beta Get Slack Channel endpoint:

```bash
curl "https://api.anthropic.com/v1/organizations/claude_tag/slack_channels/$ID?include_inherited=true" \
    -H 'anthropic-version: 2026-10-21' \
    -H 'anthropic-beta: experimental-claude-tag-2026-10-21' \
    -H "Authorization: Bearer $ANTHROPIC_API_KEY"
```

The `settings` object then holds what applies in the channel once the settings levels above it are taken into account, and every member of `sources` names the level that a value comes from. Plan for one failure case: if a settings level could not be read, the request fails with HTTP 503. It will not resolve the settings against a level it couldn't read.